**Q: Two users, two access tokens, one MCP client cache. Can user B be served the tool list fetched with user A's token?**

That depends on the `cacheScope` field the server returned. Under the Model Context Protocol (MCP) 2026-07-28 specification, the result of an authenticated `tools/list` call marked `cacheScope: "public"` may be cached by a client and shared outside the initial request's authorization context. Different access tokens can use the same cache, so B can receive the list fetched with A's token.

With `cacheScope: "private"`, the answer is no. A private response MAY be reused only for the same authorization context, and a different access token requires a different cache. `"public"` suits tool lists that are identical for all users.